A developer at a logistics firm builds Model Context Protocol (MCP) servers and has an idea for a security proposal that might need its own Working Group. She would rather talk it through live than in a long thread, and she has less than an hour to spare.

The MCP Security Interest Group's forum call fits. It takes place monthly and lasts 45 minutes. The call has two purposes: triage and routing of the topics on the published agenda, and scoping of Working Group proposals. Because triage covers what is on the published agenda, she should add her topic after the facilitators post the call for agenda in the `#security-ig` channel on the MCP Contributors Discord. The group is open to anyone, and it routes validated work to the Working Group or SEP that owns it.